Security posture's own rate limit is lower than the Compliance API's shared limit and, like it, is keyed to your parent organization. A request counts against this limit after the shared limit has let it through. For that reason, a request refused by the endpoint's own limit has still used one request of the shared limit. The `anthropic-ratelimit-requests-*` headers on the response describe the limit that refused the request. When neither limit refused it, they describe the one with fewer requests left.